**The browser doesn't redirect after a form post**

A person signing up through your Claude connector submits a form, and the browser remains on your page. In the beta feature sign-up from your connector, your Content Security Policy may be stopping the redirect. Allow both the origin of Claude's `redirect_uri` and `https://auth.claude.com` by listing them in the policy's `form-action` directive, when your policy includes one.